**Q: I assumed that losing access to the standalone Claude Science app killed everything it had running on our cluster. Do I need to resubmit those jobs?**

Losing access doesn't stop them. Jobs that Claude sent from the standalone Claude Science app to a cluster or server over SSH keep running after your app access ends, until they finish or reach their time limit. Access ended on December 16, 2026 (January 8, 2027 for Enterprise).

The results, however, don't move to Claude automatically. To collect them, wait for the job to finish, log in to the cluster or server, and copy the files you need from the job's folder under `.claude-science/jobs/` in the scratch directory that the app used.